**Terraform apply and a bucket name owned by another AWS account**

A Terraform apply for Enterprise Frontier Safeguards (EFS, in beta) customer-owned storage fails if another AWS account already has an Amazon S3 bucket with the name you entered. Terraform creates nothing, and running the apply again doesn't help. Delete the storage destination, which is the bucket's entry in the Claude Console, and connect a new one with another bucket name. Then apply with the commands that the **Connect storage** dialog gives you for the new storage destination.